`cacheScope: "public"` on a result in the Model Context Protocol (MCP), specification version 2026-07-28, declares that the response contains no user-specific data. Any client, shared gateway or caching proxy MAY store it and serve it to any user. The value suits lists of tools, prompts and resource templates, on the condition that those lists are identical for all users. Sharing can cross authorization contexts even when the result came from an authenticated endpoint.